**`user_ids[]` takes at most 10 IDs**

`user_ids[]` is a query parameter of the Claude Compliance API's user preferences endpoint (beta, Claude Enterprise organizations only) that limits results to the members you name, up to 10 user IDs. It works on the default list and also alongside `include_unset=true`, the flag that lists every current member and shows `null` for unset or withheld values.

```bash
curl --fail-with-body -sS -G \
  "https://api.anthropic.com/v1/compliance/organizations/91012d09-e48b-438e-a489-1bebfd8fa6f9/user_preferences" \
  -H "x-api-key: $ANTHROPIC_COMPLIANCE_ACCESS_KEY" \
  -H "anthropic-version: 2026-10-21" \
  --data-urlencode "include_unset=true" \
  --data-urlencode "user_ids[]=user_01WxYzAbCdEfGhJkMnPqRsTu"
```